**Choosing Between the Two Skills in the Fragua Data Spain Plugin**

The Claude marketplace carries a plugin named Fragua Data Spain, which delivers insights on Spanish real estate from Fragua by Atlas Real Estate Analytics. It ships with two skills and one connector, and the skills serve different moments in a piece of work.

*When the question is how to ask for data:* the `get-started` skill applies. It describes how to request Spanish real estate market data, listings and demographics from Fragua Data Spain. Someone who has just added the plugin and wants to know how to ask about listings would look here first.

*When the task is an analysis:* the `fragua-data-spain-governance` skill applies. Its role is to guide analyses of Spanish real estate carried out with Fragua Data Spain. Among the subjects it handles are:

- valuations and comparables
- cadastre
- market metrics, demographics and demand
- land developments
- senior living, flex living and PBSA

A valuation or a study of senior living, for example, falls within the subjects of this skill.

Alongside these skills the plugin includes its connector, also named Fragua Data Spain, whose connection goes to `apiv2.atlas-reanalytics.com`. In total the plugin consists of that connector plus `get-started` and `fragua-data-spain-governance`.